**Claude Security GitHub Action on public repositories**

The Claude Security GitHub Action, the CI form of the Claude Security plugin for Claude Code, delivers its results as a pull request review or as a report in the job summary. On a public repository, either of these can disclose a live vulnerability. If that is a concern, the plugin's CI documentation advises scanning locally instead of in CI, as described in the plugin's `README.md`.